**Delivering a renewed certificate to a Helm MCP tunnel install**

After you issue and check a new server certificate for a Claude Enterprise MCP tunnel, each Helm install needs both files. Change into the folder containing `tls.crt` and `tls.key`, generate Secret YAML from them with a client-side dry run, and pipe it in as a patch. The example assumes the install name `mcp-tunnel`. Its target is the Secret named by `serverCertSecret`, which is `tunnel-tls`:

```bash
kubectl -n mcp-tunnel create secret generic tunnel-tls \
  --from-file=tls.crt --from-file=tls.key --dry-run=client -o yaml |
  kubectl -n mcp-tunnel patch secret tunnel-tls --patch-file /dev/stdin
```